**Adding Claude-only rules on top of a shared `AGENTS.md`**

Some instructions apply to Claude Code alone, such as asking for plan mode on billing code, while the rest of a project's guidance lives in an `AGENTS.md` that every coding tool uses. Write the Claude-specific part in `CLAUDE.md`, underneath the line that imports the shared file:

```markdown
@AGENTS.md

## Claude Code

Use plan mode for changes under `src/billing/`.
```

The order to remember is import on top, Claude-specific content below. The top line is the `@AGENTS.md` import, and the heading beneath it groups what is written for Claude Code.